**`--channels` (Claude Code CLI, research preview)**

`--channels` is a Claude Code command-line flag, currently in research preview, that names the MCP servers whose channel notifications Claude should listen for in the session. Its value is a space-separated list, and each entry has the form `plugin:<name>@<marketplace>`. The flag requires Anthropic authentication, either through claude.ai or with a Console API key.

```bash
claude --channels plugin:my-notifier@my-marketplace
```

Here Claude listens for channel notifications from `my-notifier`, a plugin in the marketplace `my-marketplace`.